Whenever a warehouse-robot log analysis begins, a chat bot should post a clickable link so engineers can follow along in the browser. The developer's helper takes the object returned at creation and hunts for the workspace inside it, without success.

In Claude Managed Agents, the session response contains no workspace field, yet the Console trace link needs one. It must be the workspace that owns the API key. For a non-default workspace, copy the ID from the Anthropic Console's URL bar, or keep it as a config value beside the key:

```ts
// TypeScript; CONSOLE_WORKSPACE is this app's own setting
const workspace = process.env.CONSOLE_WORKSPACE;
const link = `https://platform.claude.com/workspaces/${workspace}/agents/sessions/${session.id}`;
```

The literal `default` is correct only when the key belongs to the organization's Default workspace.